When a network team reviews a plan to let claude.ai members use an internal Model Context Protocol (MCP) server, the direction of traffic is the first thing to settle. The connection starts inside your network and goes out to Anthropic, so outbound access is required. If your egress runs through an HTTP forward proxy, that path to Anthropic is allowed. The software making these connections is the MCP tunnel stack for Claude Enterprise, a few containers that your infrastructure team runs in a cluster or on a host.